An astronomy club's observation logger looks only at the first item of Claude's reply, finds a sentence of text there, and never touches the log file it was supposed to correct.

With the text editor tool on the Messages API, a response can hold several content blocks. In Anthropic's example, `claude-opus-5-6` puts a text block ahead of the `tool_use` block, which is its request to run the tool. Python SDK code therefore loops over `response.content` and picks blocks by type:

```python
for content in response.content:
    if content.type == "tool_use":
        result = handle_editor_tool(content)

        tool_result = {
            "type": "tool_result",
            "tool_use_id": content.id,
            "content": result,
        }
```

Here `handle_editor_tool` is the logger's own function that runs the requested command on the file. Copying `content.id` into `tool_use_id` links the outcome to the request, and the `tool_result` goes back to Claude in a user message.